**Letting two-minute turns finish before a restart**

Say the turns and background tasks on your Claude Code self-hosted runner take about 120 seconds. Add the 80 seconds needed at default settings, and the supervisor must allow at least 200 seconds after `SIGTERM` before killing the runner. That figure replaces `90` in the Kubernetes or Docker Compose recipe:

```yaml
stop_grace_period: 200s   # Kubernetes: terminationGracePeriodSeconds: 200
```

The stop timeout has to cover the wait, so the wait is picked first, here as `--drain-wait-sec 120`. Work that completes sooner ends the wait early. Runners belong to self-hosted environments (Team and Enterprise plans, public beta).